One endpoint of a travel-itinerary planner throws an error on every call, while the rest of the Python backend is healthy. That endpoint is the only one whose requests set the `fallbacks` parameter, and it recently moved to a shared client that retries refused requests automatically.

The shared client has client-side fallback, the beta SDK middleware that resends a refused Messages API request to the next Claude model in a list. A request that sets `fallbacks` conflicts with this middleware and raises an error. Keep two clients, and send any request with `fallbacks` from the one that has no middleware:

```python
from anthropic import Anthropic, BetaRefusalFallbackMiddleware

retrying_client = Anthropic(
    middleware=[BetaRefusalFallbackMiddleware([{"model": "claude-opus-4-8"}])],
)
plain_client = Anthropic()  # for requests that set fallbacks
```

Other endpoints keep calling `retrying_client.beta.messages.create`, since the middleware handles the SDK's beta Messages methods.